**The `/wiki` prefix in the Confluence Cloud REST API**

The `/wiki` prefix is the path under which the Confluence Cloud REST API lives; the API is not at the site root. The confluence-api skill in Anthropic's claude-tag-plugins repository sends all requests to `${CONFLUENCE_BASE}`, the site's `/wiki` root, and its endpoint reference warns that a missing `/wiki` gives 404s on every call. Jira on the same site works differently: it sits at the root, with paths like `/rest/api/3/...` and no `/wiki`.

```
https://your-domain.atlassian.net/wiki
```